Test requests are the first traffic that a newly configured Enterprise Frontier Safeguards (EFS) workspace receives, and they must hold no sensitive data. On Claude Models on Google Cloud (Anthropic managed), where EFS is in beta, you choose your bucket under **Sealed Safety Data storage** in the Claude Console. Until that selection takes effect, the workspace's Sealed Safety Data might go to Anthropic-managed storage in place of your bucket. A prompt such as "Name three primary colors" suits this stage because nothing in it is sensitive.